# Worked example: sharing a Claude project with three colleagues

Dana works on a Claude Team plan and wants a classic project for a product launch. Two writers will maintain it with her, and one designer only needs to ask it questions.

**Visibility.** Team and Enterprise plans offer two settings at creation. "Share with your broader organization" would let everyone in the organization view and use the project, provided administrators have enabled it. Dana needs just three people, so she picks "Keep it private," which admits only her and the members she invites.

**Invitations.** She opens the project and clicks "Share project," to the right of its name. Members can be added one at a time by name or email address, or in bulk by pasting a list of email addresses. Sharing works for her because her admin has not turned off project sharing and because the project is classic; the new version of projects (beta) can't be shared.

**Roles.** The writers get "Can edit," so they can modify instructions and knowledge, update member settings and actively contribute. On an Enterprise plan, that role could also add project tags. The designer gets "Can view," which shows the contents, knowledge and instructions and allows chatting in the project, but not editing. Dana clicks "Share" to send the invitations.

**Later changes.** When the designer begins uploading specifications, Dana opens the sharing menu, which lists all current members with their permission levels, and selects a new role. When a writer moves to other work, Dana, as the project creator, clicks that writer's current role and selects "Remove access."